**Why settings-file endpoints and keys may be ignored in an embedded Claude Code**

A user who puts `ANTHROPIC_API_KEY`, `ANTHROPIC_BASE_URL`, or `CLAUDE_CODE_USE_BEDROCK` in a settings file can find that Claude Code ignores it when running inside another platform. This is intended when that platform embeds Claude Code and handles model provider routing for it: authentication, endpoint, and provider-selection variables in settings files are skipped so the host's routing stays in force. The host platform signals this arrangement by setting `CLAUDE_CODE_PROVIDER_MANAGED_BY_HOST`.